Oskar is writing a quiz game that runs inside video sessions. His Linux program needs to receive command strings from players and know which player sent each one. The Zoom Video SDK for Linux has a command channel, `IZoomVideoSDKCmdChannel`, which `IZoomVideoSDK::getCmdChannel()` returns. Its events arrive through two callbacks of `IZoomVideoSDKDelegate`, the C++ interface for session events, as given in the API reference of the partner-built Zoom plugin (anthropics/knowledge-work-plugins):

```cpp
virtual void onCommandReceived(IZoomVideoSDKUser* sender, const zchar_t* strCmd) = 0;
virtual void onCommandChannelConnectResult(bool isSuccess) = 0;
```

`onCommandReceived` supplies both things that Oskar needs: `sender` is the user object and `strCmd` is the command string. `onCommandChannelConnectResult` takes a single boolean, `isSuccess`, for the result of connecting the channel. Oskar implements both in his delegate class and logs `isSuccess`, so that he has the connection result on record when he debugs missing commands.